**`"succeeded"` in a Claude API batch result includes refusals**

`result.type: "succeeded"` in a Claude API batch does not guarantee that the request was answered. A refused request carries this result type too. The refusal shows one level down, in the result's message, which has `stop_reason: "refusal"`. That message's `stop_details` is the same object that a refusal outside a batch returns, with fields such as `category` and `explanation`. In Python, with `message` as the parsed message of a succeeded result:

```python
if message["stop_reason"] == "refusal":
    category = message["stop_details"]["category"]
```